The owner of a small gym tries to connect her Claude organization to a class-scheduling assistant and bounces back to a blank screen. The developer's logs show a redirect with `error=access_denied` and the app's own `state` value.

In linked billing, a beta feature of Claude Platform OAuth, this error has an order of checks. The developer looks at the app first, since two causes are its own: a **Who can link** setting that blocks everyone, and an app that isn't live being used by someone missing from **Test users**.

If both are fine, the screen should say that linking didn't complete, without suggesting that she declined. It asks her to check which Claude account she signed in with and her role in the organization she wants to link. A retry button sends her to approve with a new pushed authorization request, the request that precedes an approval.